**One-level-deep references in Agent Skills**

The one-level-deep rule says that every reference file in an Agent Skill should be linked directly from `SKILL.md`, the Skill's main instruction file. Reference files are the extra documents that Claude loads as needed. Direct links ensure that Claude reads the complete file when a task calls for it. In this layout, each file is a single step away:

```markdown
# SKILL.md

**Basic usage**: [instructions in SKILL.md]
**Advanced features**: See [advanced.md](advanced.md)
**API reference**: See [reference.md](reference.md)
**Examples**: See [examples.md](examples.md)
```